**One unchecked location, two representations**

The ncr-writeup skill in Anthropic's Claude for Manufacturing plugin has Claude present containment locations in two shapes: a structured nonconformance report (NCR) record, and a table for people to read. All five locations must be addressed, including those with a zero quantity, since leaving one out reads as "none there" rather than "not checked". The two shapes show an unchecked location differently.

**Structured record.** The contract in `shared/contracts/ncr.md` requires `qty` and `uom` (the unit), so every entry carries a number. An unchecked location is written like this, and never as `null`:

```
qty: 0
uom: <the part's unit>
checked: false
```

The `checked` flag carries the meaning, because `checked: false` does not say the same thing as `qty: 0`. Should the payload ever need a way to express "unknown", the skill treats that as a contract change to raise with the contract's owner. Quietly emitting a null is ruled out.

**Human-readable table.** Here the quantity cell is built from `checked` instead of `qty`.

| State of the location | Record | Table cell |
|---|---|---|
| Not checked | `qty: 0`, `checked: false` | "not checked", with no number |
| Checked, none on hand | `qty: 0` | "0 (checked)" |

An unchecked row never reads "0 parts", because a zero in that cell would be a false statement.

Each containment entry also has an action, an owner left blank so that someone can be assigned, and an `urgency` of `immediate`, `same_day` or `routine`. Urgency determines how the table is sorted, regardless of where the parts are easiest to find. Containment takes place before anyone knows the root cause, and its purpose is to stop the damage.